**Service account to act as (optional)** is a field in Claude Tag's **Connect a Google Cloud identity** dialog that decides which identity Claude uses on Google Cloud. An email such as `claude@my-project.iam.gserviceaccount.com` makes Claude act as that service account. An empty field makes Claude act as the federated identity itself, meaning the identity from the workload identity pool, with IAM roles granted to it directly. Only addresses of the form `<name>@<project>.iam.gserviceaccount.com` are accepted.